**Pod runs as `inference-worker` in namespace `inference` on EKS. What JSON maps it to an Anthropic service account for Claude API access?**

That mapping is a Workload Identity Federation rule:

```json
{
  "name": "prod-inference",
  "issuer_id": "fdis_...",
  "match": {
    "subject_prefix": "system:serviceaccount:inference:inference-worker",
    "audience": "https://api.anthropic.com"
  },
  "target": { "type": "service_account", "service_account_id": "svac_..." },
  "workspace_id": "wrkspc_...",
  "oauth_scope": "workspace:developer",
  "token_lifetime_seconds": 3600
}
```

The `match` block checks two things in the pod's projected token: the Kubernetes `sub` claim and the Anthropic audience. `issuer_id` refers to the federation issuer registered for the cluster, and `target` names the Anthropic service account. Fill in your own `fdis_`, `svac_` and `wrkspc_` IDs. The pod needs a dedicated token projected with audience `https://api.anthropic.com`; don't reuse the default `sts.amazonaws.com` token from IAM roles for service accounts (IRSA).